A dashboard developer, Wei, is laying out a bar chart that compares add-on activity across the Claude products his company uses. Before picking colors and legend labels, he needs to know which product names can turn up in the data.

For plugin activity in the Claude organization Analytics API, the list is short. When the request uses `group_by[]=product`, the only product values on that endpoint are these three:

- `cowork`
- `claude_code`
- `chat_cowork_unified`

Each `AnalyticsPluginActivity` row is then one (plugin, product) cut for a given day, with the flat `product` key carrying the value and the counts scoped to it. Wei's legend needs three entries at most. The three-value limit is stated for the plugin endpoint specifically, so he should not carry it over to other charts without checking.